`CALL` is HubSpot's Call engagement type, which the `crm-autopilot` skill in Anthropic's Small Business plugin writes on its call path. Four fields are set: `hs_call_title` takes the event title, `hs_call_body` takes a summary, `hs_call_duration` comes from the calendar, and `hs_timestamp` takes the event start. The skill associates the engagement with the contact or contacts and with the deal.